Access is what distinguishes Claude Mythos 5.1 from Claude Fable 5.1. The two share capabilities, specifications and pricing, but Claude Mythos 5.1 is offered only to organizations verified through Anthropic's verification programs, one example being the Cyber Verification Program. An organization that wants it has two routes: apply to the program that covers its use case, or contact its Anthropic, AWS, or Google Cloud account team.